A workflow run is the background execution of a program written by an agent in Claude Managed Agents. It belongs to dynamic workflows, which Anthropic released in beta on October 9, 2026. The agent writes the program, which sends many agents out in phases and merges their results, and the server runs it in the background as the workflow run.